The Flipsnack connector for Claude reads analytics about the digital flipbooks in a Flipsnack account at three levels. The first is a single collection, for which it reports impressions, views, time spent and downloads, with an optional date range and per-page breakdown. The second is one reader of a collection. The third is totals for the whole account.